**There's a Link purchase I don't remember making, and I have Link connected to Claude Duet. What should I do right now?**

Take three actions. Deny any approval requests that are still pending, disconnect Link (Stripe's digital wallet) from Claude Duet, and contact Link Support promptly at https://support.link.com/topics/link-agent-wallet. To disconnect, select your Claude Duet avatar in Claude Duet, select payments, choose Link, and select "Disconnect." Denying pending requests matters because Claude Duet can't pay with Link until you approve the amount in the Link app. Link is available only in Claude Duet, a research preview for Pro and Max plans in the US, with a US payment method.